A hospital purchasing clerk inherits a wide workbook with blanks, repeated item names and several linked tabs, and asks what usually goes wrong when formulas are added to a file like that. The xlsx skill in the excel-demo of anthropics/claude-agent-sdk-demos keeps a list of common pitfalls:

- Check for null values with `pd.notna()`.
- Look far to the right, since fiscal-year data often sits in columns 50+.
- Search all matching occurrences, not just the first.
- Check denominators before using `/`, to avoid `#DIV/0!`.
- Write cross-sheet references in the `Sheet1!A1` format.

The skill's testing strategy has three parts. Formulas are tried on 2-3 cells before being applied broadly, every cell that a formula references is confirmed to exist, and edge cases are tested with zero, negative and very large values.